A no-code automation builder shows customers a dropdown of models for agents that call outside tool servers. Its developer wants the dropdown to hold only choices that work.

Those agents rely on the MCP connector in Claude Managed Agents (beta, header `managed-agents-2026-04-01`), which connects Model Context Protocol (MCP) servers to an agent. The supported models are:

- Fable: `claude-fable-5-2`, `claude-fable-5-1`, `claude-fable-5`
- Mythos: `claude-mythos-5-2`, `claude-mythos-5-1`, `claude-mythos-5`, `claude-mythos-preview`
- Opus: `claude-opus-5-6`, `claude-opus-5-5`, `claude-opus-5`, `claude-opus-4-8`, `claude-opus-4-7`, `claude-opus-4-6`, `claude-opus-4-5-20251101`
- Sonnet: `claude-sonnet-5-6`, `claude-sonnet-5-5`, `claude-sonnet-5`, `claude-sonnet-4-6`
- Haiku: `claude-haiku-5-5`, `claude-haiku-4-5-20251001`

That makes 20 options. The developer copies the identifiers exactly, including the date suffixes on `claude-opus-4-5-20251101` and `claude-haiku-4-5-20251001`, and passes the customer's selection as `model` when the agent is created.